**Q: I'm fairly new to this and building a token profile for our Claude API app. I want to pull usage and cost reports programmatically, but I can't find the exact parameters or what the response looks like. Where is that written down?**

Start with Anthropic's Usage and Cost Analytics API docs. The usage and cost report facts that the cost-optimization workflow relies on for its token profile come from those docs. For the full parameter and response schemas, follow the API reference pages linked from them.

These docs aren't a prerequisite for sizing savings. That step requires the platform guide "Optimizing for cost and intelligence" and the Pricing page. The analytics docs are fetched when schemas or full write-ups are needed, which is your situation.